A wedding planner notices that the morning summary on her home screen includes details from an app she connected to Claude only last week, and nothing asked her permission. This is expected for custom widgets in Claude for Android (in beta on Pro, Max, and Ultra). A widget that receives an app's content from a scheduled task doesn't ask. The scheduled task, which Claude sets up in the chat for content like a digest, can use most apps connected to Claude, including ones connected later.

To stop new content from arriving, she deletes the task under Scheduled. Deleting the widget removes the content from the widget itself, but copies may still exist in other places, such as the chat where she made the widget.